**Q: I'm new to all this and I don't build anything, I just live in Salesforce all day chasing deals and support cases. What would someone like me actually do with the Claude connector?**

The Claude marketplace listing for the Salesforce connector, which it calls the Salesforce MCP Server, names several uses for knowledge workers. It says they ask about pipeline, summarize cases, create campaigns, draft updates, and reason across accounts, opportunities and more. For your work, that could mean asking about your pipeline or requesting a summary of a support case. The listing describes these activities as "grounded in real Salesforce data." Some of the uses involve reading and reasoning over information, while others, such as creating campaigns and drafting updates, produce something new.